**Q: I'm new to the Anthropic Go SDK and need to work with the credentials kept in a vault. Where does that live on the client, and what can I do with it?**

In the Anthropic Go SDK (anthropic-sdk-go), use `client.Beta.Vaults.Credentials`. It is a beta service nested under `client.Beta.Vaults`, and it has seven methods: `New`, `Get`, `Update`, `List`, `Delete`, `Archive` and `MCPOAuthValidate`.

The Go nesting mirrors the HTTP layout, because every endpoint sits under `/v1/vaults/{vault_id}/credentials`. `New` and `List` use that path as it stands. `Get`, `Update` and `Delete` append `/{credential_id}`. `Archive` appends `/{credential_id}/archive`, and `MCPOAuthValidate` appends `/{credential_id}/mcp_oauth_validate`.